A team might want Claude to carry out jobs on a schedule or to watch a channel in Slack, in addition to responding when someone tags it with a single request. Both needs are met by features called scheduled jobs and channel watching. They belong to Claude Tag, the Anthropic product that puts Claude in a team's Slack workspace for work that belongs to the team.